A mobile app for field technicians shows a short first screen of Claude Managed Agents sessions and loads bigger batches as the user scrolls. The developer assumes that every request in a sequence must be identical, so he restarts the list whenever the batch size grows.

He doesn't need to restart. When paging through a list endpoint of Claude Managed Agents (beta, header `anthropic-beta: managed-agents-2026-04-01`) with a `page` cursor, the opaque value from a previous response, parameters such as filters and `limit` can change between requests:

```
GET /v1/sessions?limit=10
GET /v1/sessions?limit=50&page=<next_page from the first response>
```

One parameter is the exception. On endpoints that support sorting, `order` (`asc` or `desc`) has to stay the same, because the cursor encodes the order of the request that produced it. Reusing a cursor with another `order` returns a 400 error.